**Planning an event with numbers and loose ideas**

Three people organizing a company retreat keep a cost list in a message thread, and someone re-adds the totals by hand whenever a price changes. Their ideas for sessions live on sticky notes on one person's wall.

Claude has a shared artifact, meaning a work product opened beside the chat, for each half of the problem. Claude Sheets is a spreadsheet with formulas that a user, their team and Claude edit together, which fits the cost list. Claude Whiteboards is a shared board where the user, the team and Claude map out ideas together, which fits the session planning.

An organizer asks Claude for a sheet or a board, shares it with the team, and edits it directly or asks Claude for changes. Both features are in beta on paid plans, and on an Enterprise plan an organization Owner chooses whether they are on.